**As I understand it, Anthropic's `anthropic_workspace_service_account` Terraform resource exposes just three attributes that I can read but not set. Is that correct?**

That is correct. The resource, which adds a service account to a workspace in the public beta Anthropic Terraform provider, has three read-only attributes. `created_by_actor_id` is a String holding the tagged ID of the actor who created the membership. `id` is also a String, described as the tagged service account ID. `implicit` is a Boolean, true for the implicit default-workspace membership that every service account has when no explicit membership exists. The values that you set yourself are the three required arguments: `service_account_id`, `workspace_id` and `workspace_role`.